Compaction at a token threshold compares its trigger with the whole prompt, including cached content. In Anthropic's October 21, 2026 Messages API test on Claude Haiku 5.5, the conversation was summarized at the first request whose prompt had reached the trigger, with the system prompt, cache reads, and cache writes all counted. Three additional sessions with a 22,000-token system prompt and a 50,000-token trigger showed that the system prompt is part of the count.